**Q: I like knowing what's under the hood before I connect a plugin. When Claude puts together a Keel strategy from my description, what strategy and component tools does it have available?**

Two groups in the Keel plugin's tool list carry those names. The strategy tools are `keel_strategy_compose`, `keel_strategy_diff`, `keel_strategy_fork` and `keel_strategy_get`. The component tools are `keel_components_search`, `keel_components_detail_batch` and `keel_components_compose_help`. Components are the pieces that Keel strategies are made from: when you describe an idea for Hyperliquid crypto perpetual futures (perps), Claude builds it from Keel's strategy components. You build and edit strategies by describing them to Claude, and Claude can then backtest them on real Hyperliquid history.